"I only fixed a comma in a tool description, so why would Claude's earlier reasoning care?" asks the developer of a wedding-seating planner on Claude Fable 5.1. She had assumed that only the chat messages mattered when replaying a conversation through the Claude API.

On models with preserved thinking, Claude Fable 5.1 among them, each thinking block has a prefix: all the content that came before it. That means `system`, `tools`, and every earlier message. The prefix check compares this content because a block's reasoning is about exactly what preceded it. Rewording a tool changes `tools`, so it changes the prefix of every thinking block already in the conversation and makes those blocks invalid.

For a conversation in progress, she should build `system` and `tools` once, send that copy on every request, and put updates in a new message at the end.